"Enterprise Transformation with Claude on AWS: Paths to Production", an on-demand Anthropic webinar, lists three things that viewers will learn about running Claude on Amazon Web Services (AWS). The first is which path fits which workload, and why most enterprises end up running more than one. The second is what Claude Code looks like live on each path. The third is how real customers chose, what they were solving, and what shipped.